**Incident walkthrough: every check passed and the MCP tunnel pod stayed unready**

This hypothetical incident involves a Claude Enterprise MCP tunnel on Helm, install name `mcp-tunnel`. The same steps apply to a research preview tunnel only on release 3.0.0 or later.

An admin reported that adding a connector failed. The on-call engineer began with the prescribed order for that symptom: tunnel client connected, tunnel listed under **Tunnels** in the connector's organization, certificate present, URL subdomain matching a route in each install, and URL path including the MCP server's path, such as `/mcp`. The tunnel's page in claude.ai said **Ready**, but that label doesn't show the client's connection, so the first check was still open.

In the cluster, the new pod was `Running` and not Ready. That status ruled out several fixes tied to other statuses. `CreateContainerConfigError` would have meant checking that `tunnel.connectTokenSecret` names a Secret with a `connect-token` key. `Init:0/1` with the server certificate's Secret or a key missing would have meant running setup again or creating `tunnel-tls` again. `Pending` would have meant checking the cluster's room for the pod that a rollout adds. `Running` without Ready calls for two checks: the client's connection and the tunnel's capacity.

The engineer ran the tunnel client's `doctor` diagnostic, and each check passed. That result doesn't clear the tunnel, because `doctor` also passes when the tunnel is at capacity and when the log shows `exceeds limit 100`. The engineer searched for both. The log repeated `relay authenticated`, and near the start of the wait it held `relay reports this tunnel at capacity`. Stopping an unneeded tunnel client made room, and the engineer resumed the connector checks at the second item.